**Managed Agents at a glance: header, platforms, ZDR**

Claude Managed Agents uses the beta header `managed-agents-2026-04-01`. Its status is beta on each of its four platforms: the Claude API, Amazon Bedrock, Claude Platform on AWS, and Claude Models on Google Cloud (Anthropic managed). The feature is not eligible for zero data retention (ZDR). One exception exists, which is self-hosted Managed Agents under Legacy ZDR.